**Q: I remember Claude Code cutting off exchanges between sessions on different computers after 10 round trips. Is that cap still there? And do I need to pick "Always deliver" again after changing folders?**

No on both counts. Claude Code 2.1.361 (January 6, 2027) changed the limit on exchanges between sessions on different computers from 10 round trips to 30 days, and it added a choice of days in `/config`. The limit is now measured in time, not in round trips.

The same release made "Always deliver" and "stop asking", two choices for messages between your sessions, stay in effect after a switch to bypass mode, a `/cd`, or a change to a folder's settings.